**Workbench: Settings -> Privacy**

Settings -> Privacy is where feedback in Anthropic's Workbench is disabled, and it is available only to Org Admins. Feedback that users of Anthropic's commercial products explicitly report is an exception to the default of not training on their inputs and outputs, so this control governs one route by which Anthropic may receive data that it can use for model training.